**Does the Anthropic Java SDK retry failed calls on its own, or do I need a retry loop?**

It retries on its own. With default settings, the Anthropic Java SDK repeats a failed Claude API request up to two times, so a single call such as `client.messages().create(params)` can make three attempts in total: the original plus two retries. This applies only to certain errors: connection errors and timeouts, 408, 409, 429 and 5xx responses. You don't need to configure anything to get this behavior. If two retries is the wrong number for your application, the client builder has a `maxRetries` method for choosing another count.